**Anthropic Rust SDK: `ANTHROPIC_PROFILE` is set, the federation variables are set, and there's an active profile. Which one is used? And what if the named profile is broken?**

The profile named by `ANTHROPIC_PROFILE` is used. It is the first step of the credential search in `build`, ahead of the workload identity that the federation variables describe and ahead of the active profile.

A named profile that cannot be used is an error at build time: `build` returns `ConfigError::Credentials`.

All of this assumes that the search runs. It requires `ANTHROPIC_API_KEY` and `ANTHROPIC_AUTH_TOKEN` to be unset, no credential on the builder, and no `authorization`, `api-key` or `x-api-key` header supplied through `default_header` or `ANTHROPIC_CUSTOM_HEADERS`.